Three teams share one event-ticketing product: the admin panel is PHP, the alerting daemon is Rust, and on-call staff live in a terminal. All of them want a snapshot of the agent's job queue, and each currently greps log files for it.

One endpoint in Claude Managed Agents (beta, header `managed-agents-2026-04-01`) reports the work queue state of a self-hosted environment: `GET /v1/environments/{environment_id}/work/stats`. It returns:

```json
{
  "type": "work_queue_stats",
  "depth": 0,
  "pending": 0,
  "oldest_queued_at": null,
  "workers_polling": 0
}
```

Each team has a native form of the call:

- PHP: `$client->beta->environments->work->stats()`
- Java and Rust: `client.beta().environments().work().stats()`
- CLI: `ant beta:environments:work stats`
- Python, TypeScript and Ruby: `client.beta.environments.work.stats()`
- Go and C#: `client.Beta.Environments.Work.Stats()`

The call should come from outside the worker host, using the organization API key, although the environment key is also accepted.